**I'm designing the consent screen for our Claude connector. The client's metadata document has a handy `client_name` field, so I was going to show that as the app name. Any reason not to?**

Yes, there is one: the document is self-asserted. With a Client ID Metadata Document (CIMD), the `client_id` is an HTTPS URL that your authorization server fetches during `/authorize` to read the client's registration details, and the `client_name` in it is simply what the document says about itself.

When your authorization server identifies Claude through CIMD, the consent screen should name the host of the `client_id` URL as the app asking for access. Take the host from the URL that you fetched, and don't use `client_name` for that label.